# Decision Guide: Does This Claude Prompt Need XML Tags?

XML tags are paired markers, such as `<docs>` and `</docs>`, placed around part of a prompt. They exist to solve a particular problem: in a content-heavy prompt, Claude can sometimes struggle to see which text belongs together or what a given part represents. The following questions apply when writing prompts for Claude on Amazon Bedrock. The first four describe the situations where tags are most useful.

**Does the prompt include large amounts of context or data?** Use tags. They are a simple way to bring structure to such a prompt, particularly when the data is interpolated, meaning inserted into a template through placeholders.

**Does it contain several distinct types of content?** Use a tag pair for each type. In a debugging request, for example, placing the program in `<my_code>...</my_code>` and the reference material in `<docs>...</docs>` lets Claude easily distinguish the code to be debugged from the documentation that should steer the work.

**Should the boundaries between parts of the prompt be obvious?** Tags make them so.

**Could interpolated content be confused with the instructions?** Wrap that content in tags to set it apart.

**Is the interpolated content short?** Small size doesn't rule tags out. They can still add clarity, for instance by collecting a handful of related input values into a single tagged block.

**Is the prompt simple?** Expect less. Tagging a simple prompt might not bring a dramatic improvement.